**What if the compaction comes back with no summary? I'm nervous about my agent losing its whole history.**

The history is kept. In the Anthropic TypeScript SDK, `runner.compactBeforeNextTurn()` (with `betas: ['compact-2026-09-04']`) schedules a compaction: after the current turn, the tool runner asks the API for a summary and replaces its messages with the response. If the API returns no summary, the runner logs a warning and leaves the message history as it is.

The conversation therefore stays at its full length in that case. If you asked for a compaction and the history didn't shrink, check your logs for that warning.